**Why is `output_config` on my fallback entry ignored when I stream?**

*I'm using `BetaRefusalFallbackInterceptor` in the Claude Java SDK. I assumed every field on an entry overrides the request, but my `output_config` has no effect on streamed retries.*

For streaming, that assumption holds in only three SDKs. The client-side refusal fallback middleware (beta) builds each retry of a refused request from your original request plus one entry from your fallback list. On streaming requests, the Python, Go, and PHP SDKs apply all fields of the entry. The TypeScript, C#, Java, and Ruby SDKs apply `model` and `speed` only, so your Java entry's `output_config` is not used. In those four SDKs, make sure the original request's other settings suit the fallback model, since an unsupported effort level returns that model's 400 error.